Metrics-review, a skill in Anthropic's Product Management plugin, structures a review around a hierarchy with three levels. A North Star metric, the single measure that best captures a product's core value to users, sits at the top. L1 health indicators come next and cover acquisition, activation, engagement, retention, revenue and satisfaction. L2 diagnostic metrics serve for drill-down. If the user has not defined a hierarchy, the skill tells Claude to help identify the North Star and the key L1 metrics before proceeding.